**A pause with no incomplete block**

When server tool calls are still waiting for results, a request with Resumable Messages enabled (a Claude API beta) can return a response that carries `stop_details.resumption` and has no incomplete block. This is a `pause_turn` response. Resume with its token, and the API runs the server tool calls that lack a result, except skipped calls. Check too whether any response in the turn returned a `container` object. If so, every resuming request needs the latest container ID.